**My install's fingerprint isn't on the tunnel's Certificates list**

*I printed the CA fingerprint for one install of our Claude Enterprise MCP tunnel during a compromise check. Our Owner can't find it under **Certificates**. This install connected fine in the past. What goes on my list?*

Add the old certificate authority (CA) fingerprint from your records to your list of expected CAs. The rule applies to an install that has ever connected to this tunnel and now prints either nothing or a fingerprint that an Owner doesn't find under **Certificates**. The proxy can use an old CA that the command doesn't print.

If you have no record of that fingerprint and a running proxy might still serve the CA, the Owner revokes no certificate on the tunnel, contacts your Anthropic account team, and still checks the tokens.